**`CallToolRequest` names and arguments for the Spring AI Java weather server**

`CallToolRequest` carries a tool name and a map of arguments from a Java client to a Model Context Protocol (MCP) server. With the Spring AI weather server (protocol version 2025-11-25), the tool name is the name of the `@Tool` method and the map keys are that method's parameter names. The method `getWeatherForecastByLocation(double latitude, double longitude)` is therefore called like this, where `mcpClient` is an initialized synchronous `McpClient`:

```java
CallToolResult weather = mcpClient.callTool(
  new CallToolRequest("getWeatherForecastByLocation",
      Map.of("latitude", 47.6062, "longitude", -122.3321)));
```